**The `env` option in the TypeScript and Python Claude Agent SDKs**

`env` is the query option that passes environment variables, such as the subagent depth and concurrency limits, and it behaves differently by language. The TypeScript SDK replaces the subprocess environment with it, so `process.env` must be spread in to keep variables like `PATH`. The Python SDK merges it into the inherited environment. This describes TypeScript SDK v0.3.219 and Python SDK v0.2.127 and later.

```typescript
env: { ...process.env, CLAUDE_CODE_MAX_CONCURRENT_SUBAGENTS: "5" }
```

```python
env={"CLAUDE_CODE_MAX_CONCURRENT_SUBAGENTS": "5"}
```